Copying an older template seemed like a shortcut to the engineer building a ferry operator's incident-log summarizer. His new Amazon S3 bucket got an IAM role called `anthropic-efs-ingest`, and now Anthropic won't verify it.

He is activating External Storage, the customer-owned storage of Enterprise Frontier Safeguards (beta), through the Admin API. The first `message` in `error.details.failed_checks` starts with "Anthropic could not assume the verify role". Three causes need checking, in this order:

1. **Role names.** A new bucket whose roles have fixed names fails this check. Delete this External Storage, register a new bucket name, and use the setup file from Anthropic.
2. **Origin of the setup.** If the names aren't fixed, confirm that the setup was created from that file.
3. **AWS organization policy.** See whether one is blocking Anthropic.

His role name matches the first case.